A dental-supply distributor keeps its order tools on MCP servers (Model Context Protocol tool servers) in a private network and wants Claude to use them. The developer's first sketch shows one box labeled "connector" and an arrow pointing inward from the internet.

An MCP tunnel in Claude Enterprise fits this goal, but both the box and the arrow are wrong. The tunnel stack has three named components, and each one connects outward:

- `tunnel-client`, the tunnel client, reaches Anthropic's relay hostnames, `elm.relay.anthropic.com` and `maple.relay.anthropic.com`.
- `setup`, the setup component, reaches `api.anthropic.com`.
- `mcp-proxy`, the stack's proxy, reaches the distributor's MCP servers.

The stack also needs DNS. It needs no inbound firewall rules, so the inward arrow comes off the sketch. Install, upgrade and image verification add their own outbound destinations.